Learners on a shell-scripting course submit broken backup scripts, and the course builder wants Claude to save a corrected copy, try it out, and revise it if the trial fails. Her sketch splits this into three API calls, one for each step, with separate tools for editing and for running.

The Claude API's code execution tool already bundles both abilities. Adding it automatically gives Claude Bash commands, which run shell commands for system operations, and file operations, which create, view and edit files directly, code included. Neither has to be declared separately, and Claude can mix them in any combination within one request. A single call to `claude-opus-5-6` can therefore write the script, execute it, view it and edit it.

The Python SDK argument to `client.messages.create(...)` is:

```python
tools=[{"type": "code_execution_20250825", "name": "code_execution"}]
```

All of these operations happen in a sandboxed container.